About 18,000 Claude agents, which between them had done about 140,000 steps: those were the early adoption figures for External Agents, a feature of the collaborative AI workspace Notion. Customers created the agents in the first three weeks after launch. Very little marketing had gone into the release, according to product manager Eric Liu, who told Anthropic that the speed at which usage ramped up came as a pleasant surprise to Notion.